**Q: We bumped the Zoom Video SDK version in our Android project and now the build is giving us trouble. It was fine before the upgrade. What settings should I go back through?**

Four areas are worth revisiting, according to the Android troubleshooting guide in the partner-built Zoom plugin for Claude, which lives in Anthropic's knowledge-work-plugins repository. Under the heading "Build problems after SDK upgrade", it pairs them into two checks.

The first is to recheck dependency conflicts and packaging options. The second is to revisit your keep rules and the ABI (application binary interface) packaging configuration. The guide words both as repeat checks, "recheck" and "revisit", so go through these settings again after upgrading the Zoom Video SDK even if you configured them earlier.